**`client.messages.create` with a late tool result (Python)**

`client.messages.create` in the Anthropic Python SDK delivers an async tool's outcome when `tools` lists both the custom tool and the wait tool and `messages` holds the whole history. The last `user` message answers `wait` and reuses the original `tool_use_id` for the final output, which needs no `status`.

```python
client = anthropic.Anthropic()

response = client.messages.create(
    model="claude-opus-5-6",
    max_tokens=1024,
    tools=[
        {
            "name": "run_tests",
            "description": "Run the test suite of one package. A run takes minutes.",
            "input_schema": {
                "type": "object",
                "properties": {"package": {"type": "string"}},
                "required": ["package"],
            },
        },
        {"type": "wait_20261101", "name": "wait"},
    ],
    messages=[
        {"role": "user",
         "content": "Run the tests of the api package and tell me what failed."},
        {"role": "assistant", "content": [
            {"type": "tool_use", "id": "toolu_01", "name": "run_tests",
             "input": {"package": "api"}},
        ]},
        {"role": "user", "content": [
            {"type": "tool_result", "tool_use_id": "toolu_01",
             "content": "Started job 12. The tests are still running.",
             "status": "running"},
        ]},
        {"role": "assistant", "content": [
            {"type": "text", "text": "The tests are running."},
            {"type": "tool_use", "id": "toolu_02", "name": "wait", "input": {}},
        ]},
        {"role": "user", "content": [
            {"type": "tool_result", "tool_use_id": "toolu_02",
             "content": "A result arrived."},
            {"type": "tool_result", "tool_use_id": "toolu_01",
             "content": "227 passed, 1 failed: test_login"},
        ]},
    ],
)
```